Gamma, the visual communication platform powered by Claude, is available to buy through the Claude Marketplace. An organization that has an existing Anthropic commitment can apply that commitment to Gamma. The listing carries a "Request to buy" option and invites organizations to contact the team to find the right path.